A developer of a tabletop-game companion app uses two Claude models through the Claude API, one for rules questions and one for story narration. Both requests begin with the same long rulebook. In her cost dashboard, she has hard-coded a single discount for repeated input and applied it to both models.

The mechanism she is modeling is prompt caching, which bills already cached input at the cache-read rate. That rate is a small fraction of the base input price, but the fraction differs by model. One constant cannot describe every model.

She replaces the constant with a per-model value taken from Anthropic's Pricing page. To estimate savings, she takes the spend on input that is shared and byte-stable across requests and re-bills it at the cache-read rate of the model serving those requests. Caches are also per-model, so she treats the two workloads separately.